**Formula for total input with prompt caching on?**

*Claude API. Three token fields in `usage`, and I need one number.*

Add them:

```text
total_input_tokens = cache_read_input_tokens + cache_creation_input_tokens + input_tokens
```

The first term counts tokens retrieved from the cache, the second counts tokens being written to it, and the third counts only tokens after your last cache breakpoint. Take a request whose 100,000-token prefix is already cached, which writes nothing new, and which ends in a 50-token user message after the breakpoint. It reports `cache_read_input_tokens` of 100,000, `cache_creation_input_tokens` of 0 and `input_tokens` of 50. The total processed is 100,050 input tokens, although `input_tokens` by itself says 50.